**If one thinking block disappears from the middle of a conversation, is everything I cached gone?**

Only part of it. When a thinking block is dropped or cleared between Claude API requests, the cached messages miss from that block onward. The cached tools and system prompt are kept. In a conversation where the lost block sits in the fifth message, the miss starts there and runs through the rest of the history.

Position matters, which is why interleaved thinking deserves attention. Interleaved thinking places thinking blocks between tool calls, so a strip (a model removing earlier-turn thinking) or a drop can invalidate more of the prompt cache.